The "Native Bridge (Android/iOS)" step in the Zoom plugin's Virtual Agent 5-Minute Runbook (anthropics/knowledge-work-plugins, partner-built folder) ends with a URL policy check. It says to verify that the Android or iOS app has implemented a URL policy covering `target="_blank"` links and `window.open`. This check sits alongside the step's other items, which are injecting `window.zoomCampaignSdk.native` on readiness and wiring callbacks.